It is the last week of the month at Wen's bakery. Wages are due, two cafés are late paying, and tax paperwork for contractors is waiting. She wants to know how much of the money side Claude can help with.

The Finance group of Anthropic's Small Business plugin has 12 skills: ap-processor, cash-flow-snapshot, close-month, invoice-chase, month-end-prep, pay-the-bills, payroll-prep, plan-payroll, report-builder, report-pack, tax-prep and tax-season-organizer. Wen does not have to call them by name. Example requests include "Can I make payroll?", "Cash forecast", "Close the books" and "1099s", and Claude picks the right skill. The plugin does not provide financial or tax advice, so Wen should review the outputs, with a qualified professional where appropriate, before using them.